**A listing edit that doesn't arrive, a download that fails**

If a change to a plugin's listing in a third-party marketplace does not show up, the usual way to receive it is a new version of the plugin or a reinstall, since most such edits travel only by those routes. If a plugin download fails, one cause is that git couldn't apply an `insteadOf` address rewrite taken from the user's git template. Both rules date from Claude Code 2.1.340.